**Choosing SMART on FHIR scopes: a decision guide**

An app that calls a FHIR API under SMART on FHIR asks for scopes, strings that name its access and the context it receives. These questions draw on smart-auth.md, part of the fhir-developer skill in Anthropic's experimental Claude for Healthcare plugin. The letters in the examples are SMART v2 permissions: c create, r read, u update, d delete, s search.

**Who uses the app?** If patients do, choose `patient/` scopes; they need a `patient` launch context. `patient/Observation.rs` covers reading and searching the current patient's Observations, while `patient/*.rs` covers all of that patient's resources. If providers do, choose `user/` scopes, which rest on the user's access permissions: `user/Encounter.cruds` grants full CRUD and search on the Encounters that user can access. For a backend service, choose `system/` scopes, governed by a pre-configured policy; `system/*.rs` permits read and search across all resources.

**How does the app start?** An app launched from the EHR requests `launch`, and the token response then includes `patient` and `encounter`. A standalone app requests `launch/patient` for patient selection, which returns `patient`, or `launch/encounter` for encounter selection, which returns `encounter`.

**Does it need to know the user?** Add `openid fhirUser`. The response will carry an `id_token` containing a `fhirUser` claim.

**Should it receive a refresh token?** Two scopes put a `refresh_token` in the token response. Pick `offline_access` for a persistent one and `online_access` for one that is bound to the session.